Day-to-day variation was only 1–5 percentage points for most of the AI fluency behaviors that Anthropic measured in multi-turn Claude.ai conversations, so the rates were stable across the sample. That sample spanned a single week, January 20–26, 2026, which left seasonal and longitudinal effects outside its reach. These figures come from the AI Fluency Index, the Anthropic Education Report published in February 2026.